Leftover Anthropic credentials can displace the Google Cloud settings, or cause an error, in command-line calls to Claude Models on Google Cloud (Anthropic managed). The federation variables `ANTHROPIC_IDENTITY_TOKEN`, `ANTHROPIC_IDENTITY_TOKEN_FILE`, `ANTHROPIC_SERVICE_ACCOUNT_ID`, `ANTHROPIC_ORGANIZATION_ID`, and `ANTHROPIC_FEDERATION_RULE_ID` can have this effect. So can an API key, an authentication token, or a configuration profile selected through `ANTHROPIC_PROFILE` or `--profile`. All of them should be unset before running the `ant` CLI against this offering.